**Q: We ported our coding agent from Claude Opus 5.6 to Claude Sonnet 5.5. The `role: "system"` message we add after tool results is now sometimes disregarded. Is that a bug?**

It is expected behavior on that model. Claude Sonnet 5.5 and Claude Haiku 5.5 are trained to resist prompt injection that arrives through tool results. A mid-conversation system message (a `role: "system"` entry inside `messages` in the Messages API) placed directly after a tool result might be treated by these two models as untrusted text and ignored.

If the message was passing along something the end user typed, move those words on these models into a `text` block after the last `tool_result` in the same `user` message. Your application's own notices still go in a system message after that `user` message.